**Comparing the Three Science Worksheets from `k12-lesson-differentiation`**

Anthropic's `k12-lesson-differentiation` skill produces three student worksheets for a science lesson, with the ids `worksheet_group_a`, `worksheet_group_b` and `worksheet_group_c`. CER below means claim, evidence, reasoning.

| Tier | Investigation | Distinguishing features |
|---|---|---|
| Below (Group A) | Same phenomenon and investigation as At | Embedded scaffolds that fade: structured observation sheet, partial model template, CER sentence support at header level |
| At (Group B) | The original lesson's worksheet, preserved or lightly reformatted | Standard CER prompt |
| Above (Group C) | Same investigation | Extension prompt; CER with a counter-argument or rebuttal prompt |

**What never differs.** None of the three carries teacher notes, look-fors or rationale. Vocabulary, CER sentence supports, the "If you finish early" anchor task and the reflective prompt ("What are you still wondering about?") all come from the `shared` data, which makes them identical across tiers by construction. Each worksheet offers the same two sentence supports:

- "I claim ____. My evidence is ____. This supports my claim because ____."
- "I thought ____ but I observed ____. Now I think ____."

Investigation and CER task text is also common to all tiers. It is never re-typed. Each task N is pulled individually with this block, followed by a workspace block:

```json
{"type": "from_shared", "key": "tN", "label": "N"}
```

**Where the layout differs.** Only the Below worksheet may place a scaffold block, introduced as "For Task N — ...", directly above a task, and it may place at most one per task. Material that belongs to a single tier, such as the Above tier's "Go further" extension, appears as its own headed section.